**I get that streaming tool inputs eagerly is eligible for both zero data retention and HIPAA, but eligible where, exactly? Does that cover whatever URL I hit, or is it tied to a particular path?**

The applicable endpoint is `/v1/messages`. Fine-grained tool streaming, which sends a tool's input to you as Claude generates it without server-side buffering or JSON validation, is used through the Messages API, and both data handling statuses apply to that endpoint.

For zero data retention, the status is eligible, with restrictions that apply to Covered Models. For HIPAA readiness, the status is eligible. A streaming request to `/v1/messages` with `eager_input_streaming` set to `true` on a user-defined tool is the case those two statuses describe.